Windsor Paid Media is the connector included in Windsor.ai for Paid Media, a Claude marketplace plugin made by Windsor.ai. The connector connects to the host `mcp.windsor.ai`. The plugin that contains it is for creating, changing and reporting on ad campaigns from Claude through Windsor.ai, on platforms such as Google Ads, Meta Ads and TikTok Ads.